**Matching goals to frontmatter fields**

Several goals in writing a Claude Code slash command map to a frontmatter habit. Discoverability in `/help` comes from a clear description, and arguments should always be documented with `argument-hint`. Tool access should be the tightest `allowed-tools` that still works. Speed points to `haiku` and complexity to `opus`. Manual-only operation through `disable-model-invocation` is reserved for when it is necessary. Frontmatter is added only as needed and then tested to confirm it behaves as expected. The plugin-dev plugin's frontmatter reference collects these seven points as its Best Practices Summary.